# Upgrade checklist for hook and script authors moving to Claude Code 2.1.326

Automation built around Claude Code can behave differently after release 2.1.326. Work through these steps once the new version is installed.

**1. Look for hooks that always print a block decision.** A hook is a check that Claude Code runs around its tool calls, and one thing it can output is this:

```json
"decision": "block"
```

In 2.1.326 this decision holds in more cases. A hook that prints it every time may therefore start blocking calls.

**2. Re-run the shell commands you depend on.** Shell handling was tightened in three places. Code Mode's `$` shell helper refuses some values with an error, and in that case nothing runs. Auto mode stops some shell commands that ran before. On macOS, some Bash commands that used to run now ask first or are refused.

**3. Check how you read command output.** The terminal output of `claude plugin`, `mcp`, `update`, `doctor` and `auth logout` now marks success, failure and warnings consistently. A script that reads these commands through a pipe still receives the old form, because piped output was left as it was.

**4. Restart after MCP policy arrives.** When a `managed-mcp.json` file is added partway through a session, it may take effect at the next check, but only a restart of open sessions applies it in full. Test MCP-dependent workflows in a freshly started session.